**Lint rule specification: static checks for `role: "system"` entries in Claude Messages API requests**

These rules inspect a `messages` array before it is sent to a Claude model that supports mid-conversation system messages. "Content" below means `text` blocks or the beta tool-change blocks `tool_addition` and `tool_removal`. "Effort-only" means empty content that sets just the effort level. The set is partial and covers four common mistakes.

**SYS001, content at index 0.** Flag a `system` entry with content that opens the array. Suggested fix: move instructions that hold from the start into the top-level `system` field. Do not flag a lone effort-only entry, which is permitted first.

**SYS002, mixed run.** Treat adjacent `system` entries as one group. If a single member has content, apply the content placement rules to all of them. A group with no content renders nothing and may follow any turn, but it must come after everything already sent.

**SYS003, split tool call.** Flag content inserted after a `tool_use` block and before the matching `tool_result`, which the API answers with a 400 error. Suggested fix: shift the entry to follow the `user` turn holding the `tool_result` blocks.

**SYS004, turn-scoped misuse.** An entry with `clear_at: "next_user_message"` is turn-scoped and requires the `mid-conversation-system-clear-at-2026-08-21` beta header. Flag any `tool_addition`, `tool_removal`, `output_config` or `cache_control` on it, because it accepts text only. This entry passes:

```json
{"role": "system", "clear_at": "next_user_message", "content": "Answer in one sentence."}
```

Also compare against the previous request, and flag a cleared entry that was dropped or altered by even one byte.